**The `excludedCommands` key and the limits of Bash sandboxing**

`excludedCommands` is a Claude Code settings key that developers can use to exclude more commands from Bash sandboxing, the feature that has the operating system limit the writes and network reach of Claude's shell commands. Developers can do this even when their organization requires sandboxing through a managed policy. Some tools and commands also run unsandboxed under such a policy regardless. Bash sandboxing in Claude Code isn't a security boundary.